**Worked example: collecting three candidate answers from Claude Opus 5.6**

A developer wants three draft answers to one prompt so that a reviewer can pick the best. The tool is the OpenAI Python SDK, connected to the Claude API through Anthropic's OpenAI SDK compatibility layer, which exists mainly for testing and comparing models rather than for production use.

A single request cannot deliver the drafts. Responses from the layer always contain one item in `choices[]`, and the request field `n` must be exactly 1 or the call returns a 400 error. Three drafts therefore take three calls:

```python
import os

from openai import OpenAI

client = OpenAI(
    api_key=os.environ.get("ANTHROPIC_API_KEY"),
    base_url="https://api.anthropic.com/v1/",
)

drafts, spent = [], 0
for _ in range(3):
    response = client.chat.completions.create(
        model="claude-opus-5-6",
        messages=[{"role": "user", "content": "Name a hiking newsletter."}],
    )
    message = response.choices[0].message
    drafts.append((message.role, message.content))
    spent += response.usage.total_tokens
```

A personal or service account key scoped to the organization also needs the `anthropic-workspace-id` header on each request.

Every pass stores the author from `choices[].message.role` and the text from `choices[].message.content`, two fully supported fields. The running sum uses `usage.total_tokens`. Separate sums of `usage.prompt_tokens` and `usage.completion_tokens` would work too. A finer split is unavailable, since `usage.prompt_tokens_details` and `usage.completion_tokens_details` are always empty.

If the loop grows to many prompts, header-reading code can watch the token budget. It finds the limit in `x-ratelimit-tokens`, not in OpenAI's `x-ratelimit-limit-tokens`, which is never returned. What is left appears in `x-ratelimit-remaining-tokens` and the reset in `x-ratelimit-reset-tokens`, both fully supported.

Repeating the exercise on another model means changing the `model` string. OpenAI SDK compatibility is available on every Claude model, and on the Claude API the Messages API has the status Available for all models.